A car rental company runs a job that updates the network ranges permitted to reach Claude whenever a branch opens. One afternoon the job gets a 409 response, just after an admin edited the same list on the settings page.

The 409 comes from a version check in the Admin API's IP allowlist endpoints, which are in beta. Each update carries the `ip_ranges_version` from an earlier read. If that version no longer matches the stored list and the request would change the list, the API returns 409 and saves nothing.

The fix is to read the list again, apply the change to the fresh copy, and send the result. In the Python SDK, which sends the beta header automatically:

```python
client = anthropic.Anthropic()

current = client.beta.organization.ip_allowlist.retrieve()

allowlist = client.beta.organization.ip_allowlist.update(
    ip_ranges=[*current.ip_ranges, "2001:db8::/48"],
    ip_ranges_version=current.ip_ranges_version,
)
```